The policy-monitor skill in Anthropic's claude-for-legal repository explains policy drift, the gap between an AI policy and actual practice, with three situations. An AI impact assessment (AIA) approves a new AI use case with a human-oversight condition. A vendor AI agreement permits data processing that the policy doesn't mention. A triage result marks a new category of deployment as conditional, with a disclosure requirement attached. In each situation the policy sits unchanged, and catching that mismatch is what the skill is for.